"Summarize the chat so far" is the whole prompt that a sourdough-coaching app sends when a conversation with Claude Fable 5.1 grows long. The app's own code swaps the history for the result, and the coach then asks bakers again which flour they use and repeats troubleshooting it already did.

Shrinking a conversation in the app's own code is client-side compaction, and Claude Fable 5.1 does well when told what the summary is for. The recommended instruction for this case begins:

```text
Summarize the transcript inside <summary></summary> tags. Include relevant information in the summary such that this conversation will be continued by a new context window without needing to redo work or be reprovided with relevant constraints or context.
```

The full instruction goes on to list six categories to preserve and explains how to weight the user's words against the model's. Apps on server-side compaction already get this kind of guidance.